**`INVALID_PARAMS` for incomplete `_meta`**

`INVALID_PARAMS` is the error a Model Context Protocol (MCP) server MUST use, under SEP-2575 (created 2025-06-18), to reject a request whose `_meta` lacks a required field. Such a request counts as malformed. The required fields are `io.modelcontextprotocol/protocolVersion`, `io.modelcontextprotocol/clientInfo` and `io.modelcontextprotocol/clientCapabilities`. Over HTTP, the rejection comes with status `400 Bad Request`. SEP-2575 has Final status and is preserved as a historical record, so the current MCP specification is the authoritative reference.